The owner of a small software agency is deciding whether staff can add a diff-review tool to Claude Code. Having heard that it was made with AI, she asks which model was involved and whether the tool sends off model requests of its own while people use it.

The tool is Replay Theater, a Claude Code mod (a plugin with a hooks module) from the anthropics/claude-code-playground repository. It was built with Claude in Claude Code, and its test runs and screenshots used Claude Sonnet 5. The mod itself doesn't call a model. Its work consists of recording the Edit, Write and MultiEdit tool calls that Claude makes during a turn and showing them afterwards as diffs in a pane. The transcript of the build is not shared, because the build ran in an internal workspace.